Staring at an empty project folder, a school IT coordinator has a working local server for reading timetable files but has never written the file that describes it to the host. She would rather be guided through it than write it by hand, and she wants a check before building the final package.

The build-mcpb skill in Anthropic's mcp-server-dev plugin lists commands for both moments. An MCPB bundle, a local MCP server packaged with its runtime, depends on a `manifest.json`. The first time, `init` creates that manifest interactively. Later, `validate` checks it against the schema, and then `pack` builds the bundle:

```bash
# Interactive manifest creation (first time)
npx @anthropic-ai/mcpb init

# Validate manifest against schema, then pack
npx @anthropic-ai/mcpb validate
npx @anthropic-ai/mcpb pack
```

She runs `init` once at the start and `validate` before packing.